A homework-help app uses Claude Haiku 4.5 with a calculator function and a fixed reasoning budget. The developer wants the model to reconsider after each calculation before starting another.

Claude Haiku 4.5 supports only manual extended thinking, the legacy Claude API mode written `thinking: {"type": "enabled", "budget_tokens": N}`. To make that mode think between tool calls, a behavior named interleaved thinking, the request needs a beta header: `interleaved-thinking-2025-05-14`.

The header works on four models: Claude Sonnet 4.6 (where it is deprecated), Claude Opus 4.5, Claude Sonnet 4.5 and Claude Haiku 4.5. In the Python SDK it goes in `betas`, with `calculator_tool` as the tool definition:

```python
response = client.beta.messages.create(
    model="claude-haiku-4-5-20251001",
    max_tokens=16000,
    thinking={"type": "enabled", "budget_tokens": 10000},
    tools=[calculator_tool],
    messages=[{"role": "user", "content": "Compute 15% of 240, then add 18."}],
    betas=["interleaved-thinking-2025-05-14"],
)
```